The Add-Ins for Outlook dialog, at https://aka.ms/olksideload, is where people who use Outlook on Mac remove Claude for Outlook. Open that address in a browser, find Claude in the dialog, and remove it there. If no option to remove it appears, your administrator manages the add-in and needs to be asked to remove it.